**I'm on Ubuntu 26.04 and wrote my own `/etc/apparmor.d/bwrap` profile so Claude Code's Bash sandboxing can use bubblewrap. That one file is all I need, isn't it?**

On Ubuntu 26.04 there's an extra step. Ubuntu's own profile, `/etc/apparmor.d/bwrap-userns-restrict`, exists on that release, and you need to disable it so that it can't override yours. Do the same on any Ubuntu system where that file is present:

```bash
sudo ln -s /etc/apparmor.d/bwrap-userns-restrict /etc/apparmor.d/disable/
```

Afterward, run `sudo systemctl reload apparmor` to load your profile, and restart Claude Code. While the profile you added remains, other programs can also use bubblewrap to get around Ubuntu's security restriction on user namespaces.